**Does every Anthropic PHP client need the tracer provider passed in?**

*I've got an OpenTelemetry `TracerProvider` built, and I assumed I'd have to hand it to each `Anthropic\Client` I construct. We construct clients in several places, so I'd love to skip that. Can I?*

You can. Register the provider globally with the builder on `OpenTelemetry\SDK\Sdk`, then construct the Anthropic PHP SDK client with no arguments:

```php
use Anthropic\Client;
use OpenTelemetry\API\Trace\Propagation\TraceContextPropagator;
use OpenTelemetry\SDK\Sdk;

Sdk::builder()
    ->setTracerProvider($tracerProvider)
    ->setPropagator(TraceContextPropagator::getInstance())
    ->buildAndRegisterGlobal();

$client = new Client();
```

The chain sets the tracer provider, sets the trace context propagator, and ends in `buildAndRegisterGlobal()`, which performs the global registration. A plain `new Client()` is enough after that. Run the chain before the first Claude API call that should be traced.